"When should I actually hold a sale?" Marcus engraves wooden gifts for his Etsy shop and has so far discounted whenever orders felt slow. He would like dates picked on purpose, and he wants to know whether his usual 15% off holds up.

Both halves of that question are handled by choose-sale-dates, a skill in the Sale & Profit Check for Etsy plugin from the Claude marketplace. It shows the next good moments for an Etsy sale, with Black Friday and Mother's Day as examples of such moments. It also checks the profit for a planned percentage, so Marcus can put in his 15% and look at timing and earnings together. The skill is intended for sellers who ask when to run a sale or who want a sale plan, which matches what Marcus is after.